More than 15 million users across India manage credit cards, follow their credit scores and keep watch on their financial activity through one financial technology platform, which also rewards them for timely payments. That platform is CRED, the subject of an Anthropic customer story about how its engineering team applied Claude to software development.